**Add notification** and **Edit**, next to **Email notifications** on the Claude Console's Spend limits page (`platform.claude.com/spending/spend-limits`), configure email alerts for a Claude Platform workspace. An alert goes out when spending reaches an amount that you choose. The option carries one condition: it is available if Anthropic bills your organization directly.